A warehouse operations team noticed that their agent's stock checks sometimes never start. Their client waits until the session pauses, or until a webhook fires, and only then looks for tool calls to run. Meanwhile the agent stays busy drafting reorder reports.

The session is a Claude Managed Agents session (beta, header `managed-agents-2026-04-01`) with async tools, where the agent keeps working while its tool calls are open. Such a session stays `running` while other work continues. A `session.status_idle` event or a webhook for the stock check might therefore never come.

The fix is to keep an event stream open and act on each tool call's own event. For an allowed custom tool call, the `agent.custom_tool_use` event is the signal to start the stock check. The client keeps reading the stream while the check runs, then sends a `user.custom_tool_result` event when it completes.